"Investigate," "fix" and "decide" are three separate requests, and for that reason an escalation from support should state plainly what it needs from the receiving team. The instruction to be clear about the ask is the third of seven escalation best practices in the customer-escalation skill, a component of the customer-support plugin in Anthropic's knowledge-work-plugins repository.